**I've been telling my team that a Claude Code session started with `--worktree` physically can't touch the main checkout. Is that right?**

That overstates it. Worktree isolation blocks specific tool calls, and a command can still reach the main checkout. One route needs no git at all: the command writes files there, for example with `cp` or a shell redirect. Another route uses git in a way that hides its location from Claude Code, which judges git redirects from the command's text. Git running inside a script, or a command that works out the path as it runs, can get through. Your Claude Code permissions and sandboxing settings still apply to those commands, so look to those settings for what such commands may do.